A contact center administrator at a travel agency wants a script that shows every call-routing setup in the account, brings in a new one, tweaks an existing one and removes one that is no longer used.

In the Zoom Contact Center API these setups are flows, and the Zoom plugin's endpoint inventory in Anthropic's knowledge-work-plugins repository lists five operations that cover the job. The collection path lists and imports; the path with a flow ID reads, edits and deletes one flow:

```
GET    /contact_center/flows            listFlows
POST   /contact_center/flows            ImportFlow
GET    /contact_center/flows/{flowId}   getAFlow
PATCH  /contact_center/flows/{flowId}   EditFlow
DELETE /contact_center/flows/{flowId}   DeleteFlow
```

Note that the POST on the collection is summarized as "Import a flow". All paths go after `https://api.zoom.us/v2`.